An IT lead offboarding a departing analyst runs three steps: update an API key, archive a service account, and remove the user. Suppose any of them returns HTTP 403 because the API couldn't confirm the request came from her organization. What actually changed?

In the Claude API, this Organization error is `api_key_requester_unconfirmed`, and the state it leaves depends on the operation:

- **Updating an API key:** the key did not change.
- **Archiving a service account:** the account is archived, but some of its API keys are not.
- **Removing a user:** the person is still a member, but they may be signed out and some of their API keys may be turned off.

The last two can leave partial results. Sending the same request again is safe, and if the error continues she should give Anthropic support the response's `request_id`.